**What sits between the Messages API and an MCP server?**

*Beginner question. I found a remote MCP server I want Claude to use. What piece of software do I put in the middle?*

You can skip the middle piece. MCP stands for Model Context Protocol, and Claude Platform offers an MCP connector that connects to remote MCP servers straight from the Messages API, without a separate MCP client.

The connector is grouped with the server tools, alongside web search, web fetch, code execution, advisor, and tool search. That group needs no handler code in your application. Building your own MCP client remains possible, and the Model Context Protocol project publishes a guide for it, but reaching a remote server through the connector doesn't require one.